**Q: For paging through Claude for Government audit events, can I build the `after_id` value myself from the last event I stored? It would simplify my state handling.**

Don't construct it. In Claude for Government Compliance API responses, `first_id` and `last_id` are opaque cursors, meaning values that you hand back exactly as you received them. Send the previous response's `last_id` as `after_id` to continue, or its `first_id` as `before_id` to page in the other direction. The two parameters can't be combined in one request.

```http
GET https://<claude-for-government-host>/gateway-api/v1/compliance/activities?after_id=<last_id>
x-api-key: <your-compliance-api-key>
```

For state between scheduled runs, store a timestamp and pass it as `since`.